**Deciding which people get which Claude capabilities**

Two layers determine whether a given employee can create or share a skill in Claude. The outer layer is the organization-wide policy on the Policy tab of Organization settings > Plugins & skills. Inside that boundary, the person's role determines whether they can create and share skills, and whether they have capabilities like Cowork, Code and others. The role layer is role-based access control, or RBAC, and it applies only within what the org-level policy allows.